**`evaluated_permission` drives the shared pause sequence**

`evaluated_permission` is the value to check on a tool call event in Claude Managed Agents (beta); Java and PHP spell it `evaluatedPermission`, and C# and Go use `EvaluatedPermission`. The call reaches you as `agent.custom_tool_use`, `agent.tool_use` or `agent.mcp_tool_use`. A value of `ask` calls for a `user.tool_confirmation` event. An allowed custom tool call requires you to run the tool and send `user.custom_tool_result`. Custom tool calls and permission-policy confirmations both follow this sequence, and the session continues after every blocking call has been resolved.